**`claude gateway --config gateway.yaml` behind an existing ingress**

The `claude gateway` command runs the Claude apps gateway server, a self-hosted service between Claude Code clients and a model provider, from the same `claude` binary that runs Claude Code. An operator who already has a TLS-terminating ingress can skip Docker Compose and start it directly:

```bash
claude gateway --config gateway.yaml
```

In `gateway.yaml`, set `public_url` to the ingress origin and bind `listen` to a loopback or cluster-internal address. The server runs only on the native Linux binary. macOS works for local development, and Windows isn't supported as a server platform.